A payroll-explainer chatbot is licensed to dozens of accounting firms, and its developer worries that one firm's misuse could bring enforcement down on the whole Claude API organization. She looks for a single call that both names the firm and sends the message.

The Claude API uses two calls for this, built on user profiles, which are records of end customers. The first call, `client.user_profiles.create(...)` in Python or `client.userProfiles.create` in TypeScript, registers the firm and returns a profile with a `uprof_` ID. The second is `client.messages.create`, which receives that profile's `id` as `user_profile_id` (each SDK uses its own casing). A safety enforcement action can then apply to that firm instead of the organization.

Creation isn't idempotent, so she registers each firm once and stores the ID on its customer record. Any request sent without a profile is attributed to no customer.